**I figured self-hosted Claude Managed Agents already has a grace period after a stop signal. What's the default length?**

Zero. `server.shutdown_delay` (`CMA_SERVER__SHUTDOWN_DELAY`) defaults to `0s`, so there is no period of continued serving until you configure one. The setting says how long the server keeps serving after it receives a stop signal, and the maximum is `5m`. For the length of the delay, the readiness probe answers `not_ready` even though the server is still handling traffic.

The value is a duration, meaning a number with a unit. For 30 seconds:

```yaml
server:
  shutdown_delay: 30s
```